When `stop_details.fallback_has_prefill_claim` is `true` on a Claude refusal, the fallback credit token (beta) also redeems if the retry simply resends the unchanged request. The exception is a refusal that came after server or MCP tools ran. The field isn't guaranteed to be present: on some cloud platforms it is missing even though `fallback_credit_token` has a value, and parsing code needs to allow for that.